QuickBooks Term Loan, Line of Credit, the QuickBooks Business Loan Marketplace and the Intuit Business Credit Card, which WebBank issues, are the QuickBooks Capital small-business financing topics handled by one skill for Claude. That skill is named lending. It is among the skills in the Claude marketplace plugin "[Retiring] Intuit QuickBooks", which leaves the directory on Dec 22, 2026.